**Q: What does the inline JSON look like for blocking a tool and running a command before Bash calls in the Claude Code Base Action?**

Both go in the `settings` input of `anthropics/claude-code-base-action@beta`. The `permissions` object takes `allow` and `deny` lists of tool names, and the example in the action's README allows `Bash` and `Read` while denying `WebFetch`. The `hooks` object can define a `PreToolUse` entry with a `matcher` such as `"Bash"`. Inside that entry, each hook has `"type": "command"` and a `command` to run.

```yaml
settings: |
  {
    "permissions": {
      "allow": ["Bash", "Read"],
      "deny": ["WebFetch"]
    },
    "hooks": {
      "PreToolUse": [{
        "matcher": "Bash",
        "hooks": [{
          "type": "command",
          "command": "echo Running bash command..."
        }]
      }]
    }
  }
```